**`client.beta.agents.create()` supplies what a session depends on**

`client.beta.agents.create()` produces the agent that a Claude Managed Agents session has to reference, which makes it the first step when provisioning from Ruby code. A session needs an agent that already exists. The agent is persistent, so this step happens once in setup and is not repeated for each request.

```ruby
# 1. Agent
agent = client.beta.agents.create(
  name: "Coding Assistant",
  model: :"claude-opus-5-6",
  system_: "You are a helpful coding assistant."
)

# 2. Session
session = client.beta.sessions.create(
  agent: agent.id,
  environment_id: environment.id
)
```